**Q: My QuickDesign UGC video came out low-res and also needs new captions. I figure upscaling happens once the segments are joined, not per segment. True?**

True. When a generated video is too low-resolution, the UGC video pipeline in the QuickDesign skill (anthropics/claude-plugins-community) uses `topaz-video-upscale` or `bytedance-video-upscale`, and it says to run the upscaler after the final concat, the step that joins the segments into one video. The card `../models/topaz-video-upscale.md` has the details. Captions are handled by a different model: `fal-auto-subtitle` adds a new caption to an already-rendered video. The skill marks it as post-processing only and documents it in `../references/auto-subtitle.md`.